After a week of testing, a freelance developer wants her sandbox assistant's instructions reworded. She worries that pushing the change will leave her with a second, duplicate agent to keep track of.

It will not. In the Docker self-hosted sandbox demo from `anthropics/claude-quickstarts`, the agent lives in `agents/sandbox-demo.md`, where the frontmatter (the YAML block at the top) is the configuration and the text below it is the system prompt. Changing either part and running `ant apply` again publishes a new version of the same agent. The `ant` CLI keeps the agent's ID and version in `claude-lock.json`.

She edits the prompt text, then runs this from the demo's directory:

```sh
ant apply .
```

A change to the frontmatter, such as a new `description`, is published the same way.